A regulatory affairs associate handles four devices: three already went through different FDA routes, and one is still investigational. He needs to know which number and date belong in each study protocol.

The clinical-trial-protocol skill in Anthropic's healthcare plugin settles this in part C2, Regulatory Classification, of the Device Background (about 30 lines). Claude states the FDA class, I, II or III, with a rationale, and gives the product code if known. The remaining entry depends on the regulatory pathway:

- 510(k): the K-number and clearance date
- De Novo: the DEN-number and classification date
- PMA: the P-number and approval date
- Investigational: the statement "Investigational device, IDE application submitted/pending"

IDE is the pathway the skill supports for medical device studies. The generated text is preliminary and is not regulatory advice, nor a substitute for FDA Pre-Submission meetings.